Suppose one particular Messages API request must include advice from the stronger model, and leaving that decision to the executor (the model doing the task) is not enough. With the beta advisor tool, the setting for this is `tool_choice` with the value `{"type": "tool", "name": "advisor"}`. Java and PHP name it `toolChoice`, while C# and Go name it `ToolChoice`. If the Claude API answers with `400 invalid_request_error`, check whether the executor model accepts forced tool use, and check whether the request sets manual extended thinking (`thinking: {type: "enabled"}`) where adaptive thinking is needed.